**Every OAuth setup I've done made me list scopes. Which ones are mandatory for Salesforce in Claude Tag? I can't even find the field.**

The form doesn't require any. In the Claude Tag Salesforce connect form, **Scopes** is an optional field, and it sits on the **Advanced** tab, which is likely why you missed it. Leave it empty unless your Salesforce app requires specific scopes; in that one case, enter the scopes the app needs.

To limit what Claude can reach in Salesforce, use the Permission Set assigned to the app's dedicated integration user, scoped to the objects and fields Claude should have. Read-only is the recommended place to begin.